**I'm new to Terraform. Our Anthropic organization already has an OpenTelemetry destination set up. Can I bring it under Terraform instead of creating another one?**

Yes. The Anthropic Terraform provider, currently a public beta, supports importing an existing destination into the `anthropic_beta_telemetry_destination` resource. Run the `terraform import` command with the resource address followed by the destination's ID:

```shell
terraform import anthropic_beta_telemetry_destination.example_beta_telemetry_destination '<destination_id>'
```

Here `example_beta_telemetry_destination` is only a sample resource name, so use the name of your own resource block. Replace `<destination_id>` with the destination's unique ID, which has the form `tdst_...`. A resource block with that sample name and the two required arguments looks like this:

```terraform
resource "anthropic_beta_telemetry_destination" "example_beta_telemetry_destination" {
  endpoint_url = "https://gateway.example.com"
  workspaces   = { all = {} }
}
```